**The `customer-zdr-eligibility` prompt: setup and limits**

`/claude-api customer-zdr-eligibility` makes Claude Code write the code that checks which of your customers qualify for zero data retention (ZDR) on certain Claude Platform models. Run `claude update` first, then enter the prompt in the repository that builds your requests:

```text
/claude-api customer-zdr-eligibility
```

It fails in three setups: telemetry off, Claude Code running through a cloud platform, or Claude Code running through a Claude apps gateway. Never paste end-customer names or Anthropic's eligibility list into Claude Code.